`test-fixtures/corpus/threads/INC-2039.md` in the GitHub repository anthropics/oncall-kit is a made-up incident thread used as a test fixture, and its heading says so: "FICTIONAL — test fixture". It is one of the fictional threads kept under `test-fixtures/corpus/threads/`. Dated 2026-06-14, it models a short incident record. An alerts bot reports `deploy-lag` firing, and a responder named Priya Shah acknowledges it and lists her investigation steps. She then states the root cause ("migration step slow; deploys queued behind it") and the fix ("split migration"). At +31m she confirms that metrics are back to baseline and resolves the incident.